Step 6 of the civil workflow in the `/claim-chart` skill, from Anthropic's claude-for-legal repository, is an audit run in the review sub-mode. It applies to an opposing party's motion for summary judgment (MSJ) brief, a motion to dismiss, or outside counsel's draft. For each element of the claim, the audit asks three things: whether their cited evidence actually proves the element, where their chart is thin, and what the strongest counter is.